**Order of work in the S&P Global `earnings-preview-single` skill**

The `earnings-preview-single` skill, part of the partner-built S&P Global plugin in Anthropic's `anthropics/financial-services` repository, builds an HTML earnings preview for one company in numbered phases. Its rules fix what Claude does at each point.

**Start of Phase 1.** Claude creates the working directory:

```bash
mkdir -p /tmp/earnings-preview
```

**After every MCP tool call.** The Intermediate File Rule has Claude write the raw data to a file in `/tmp/earnings-preview/` as soon as the call returns and before making the next call. The stated reason is to protect the data from context window compression, so nothing may be held only in memory.

**When the earnings call name arrives.** `get_next_earnings_from_identifiers` or `get_earnings_from_identifiers` returns the name of the earnings call. Under the Fiscal Quarter Rule, the quarter and fiscal year in that name are the ones used, verbatim, in the report title, headers, tables and all references. An ambiguous name is cross-referenced against the period labels from `get_financial_line_item_from_identifiers`.

**Through the end of Phase 5.** Phases 1-5 cover research and data collection. The skill's Critical Rule says all of them must be complete before any part of the report is written.

**Before Phase 7.** Phase 7 generates the HTML report. Ahead of it, Claude reads every intermediate file back into context with `cat`, for example:

```bash
cat /tmp/earnings-preview/company-info.txt
cat /tmp/earnings-preview/transcript-extracts.txt
```

The skill treats these files, and not memory of the earlier conversation, as the single source of truth for each number, quote and source URL. It warns that skipping the read-back means the report "WILL contain errors."